A strict tool call (from a tool marked `strict: true`) that seems absent or incomplete on Claude Opus 4.6 sends many developers to the Claude API's troubleshooting guidance. On a Claude 5.5 or earlier model, the parts to keep are the advice to run tools only at `tool_use` and the warning on when to run tool calls. Everything else in "A strict tool call is missing or cut off" and "When a call doesn't match" concerns later models only.